**Q: I'm new to Zoom's API. My app has to look at the account-level settings for our Cisco and Polycom rooms and sometimes change them. What permissions do I ask for?**

Those settings sit in the Account group of Zoom's Conference Room Connector (CRC) API. The Zoom plugin in Anthropic's knowledge-work-plugins repository lists the granular OAuth scopes for the two endpoints involved. "Get Cisco/Polycom Room Account Setting" uses `crc:read:rooms_account_settings:admin` or `crc:read:rooms_account_settings:master`. "Update Cisco/Polycom Room Account Setting" uses `crc:update:rooms_account_settings:admin` or `crc:update:rooms_account_settings:master`. Both endpoints share the resource name `rooms_account_settings`; the action changes from `read` for viewing to `update` for changing.